A helper function that builds Skills API URLs for Claude Platform never has more than two values to substitute. One says which skill the request concerns, and the other says which version of that skill. The second value is needed only when fetching or deleting a single version, through Get Version or Delete Version at `/v1/skills/{id}/versions/{version}`, the only operations that take both. In the path templates, the skill value is written `{id}` and the version value `{version}`.